**Getting the MyChatBot agent onto my site and messaging apps: which connector tools handle that?**

For your website, the MyChatBot connector for Claude adds a chat widget, and the tool is `create_website_widget`. Telegram, WhatsApp and Instagram are each connected with one link, and every app has its own tool:

```
get_channel_setup_link_telegram
get_channel_setup_link_whatsapp
get_channel_setup_link_instagram
```

Connecting all three messaging apps therefore takes three links. These are the four channels on which the MyChatBot AI sales agent talks to customers, and the setup is done from your Claude chat in plain English.